**Getting a 400 on `events.send` at `requires_action`, even though `async_tools` is enabled. Why?**

Check what the request contains. Async tools in Claude Managed Agents let the agent keep working while calls run, and they make a plain `user.message` acceptable at `requires_action`. They don't open that state to every request. Some still get a 400 there, for example:

- a `user.define_outcome`;
- a `user.message` that is sent with a `user.interrupt` in the same request.

Those two are examples, not the complete list. A further cause is spending: a `user.message` sent when the session is at its budget is rejected with a 400 as well. If your request held only a message, check whether the session has reached its budget.